Slides, self-reading decks, A4 layouts and web portals are four different ways to show shared content, and readers may prefer one over another. A Claude marketplace listing says its links can take any of these forms and that the format is matched automatically to the viewer's preferred way of consuming them. The plugin behind that claim is Docfarm, which hosts and shares documents built with Claude.